Suppose an agent on the Claude API sits idle for longer than its 5-minute prompt cache lasts, and the developer wants the cached prefix to survive without generating any text. Sending the unchanged prefix again with `max_tokens: 0` does this, on a 4-minute schedule that runs from the start of the prior request. In Anthropic's Claude Fable 5.1 runs of August 26, 2026, no output tokens were reported for these calls, and the cache was refreshed whenever one was answered. Such a call is known as a keep-alive request.